**Q: Hi! I'm poking around Anthropic's Rust SDK and want to fetch info about my organization. Is there an endpoint where I have to put the org's ID in the URL?**

The path has no ID placeholder. In the Anthropic Rust SDK you call `client.organization().retrieve(...)` with an `OrganizationRetrieveParams` value, and it sends `GET /v1/organizations/me`. Awaiting that call returns an `OrganizationInfo`. The accessor name is singular, `organization()`, even though the URL uses the plural `organizations`. The same accessor is also the starting point for nested resources such as `client.organization().api_keys()` and `client.organization().external_keys()`.